Podcast and recording work has an entry among the plugins in the Claude marketplace. Someone looking there for a plugin tied to a podcast and recording platform will find one named Riverside, after the Riverside platform that it serves. The entry is marked as Anthropic verified, and its address is claude.com/marketplace/plugins/riverside.